A tooling lead maintains a catalog of Claude Code add-ons for her team, all living in the same git repository as the catalog itself. She fixed the catalog to one specific commit, then pushed a newer version of an add-on, and teammates still have the older code.

The catalog is a plugin marketplace, and Claude Code 2.1.359 (January 5, 2027) changed how its pin carries over to plugins. For plugins listed with their marketplace's own git address, if the marketplace's `ref` is a commit id, they began staying at that commit. The exception is a plugin that names a `ref` or `sha` of its own.

Both conditions hold here: her plugins use the marketplace's address, and its `ref` is a commit id. To let one plugin sit at a different point in the repository, she has that plugin's listing name a `ref` or `sha`.